Asking for an eight-hour key from a credential that expires in two hours yields a key that lasts two hours on Claude Platform on AWS. The rule takes the smallest of the requested duration, the underlying credential's expiry and a 12-hour ceiling, so a 24-hour request is never good for more than 12. These are short-term API keys, supported where SigV4 is impractical, as in a browser or a simple script. The per-language token-generator package mints them, and the client receives one as `api_key`.